Someone preparing a video-on-demand encoding on Bitmovin might want AV1 per-title for user-generated content (UGC), hardware-accelerated H.264 for sports clips, H.264 per-title, an H.264 fixed ladder, or a custom-built template. The Bitmovin plugin for Claude includes a skill that leads the user through creating and starting any of these, and its name is `bitmovin-encoding-vod`.